To read the values that a project tag key has on its list, an eligible Claude Enterprise organization sends a GET request to the key's `values` path in the Claude Admin API:

```
GET /v1/organizations/apps/project_tag_keys/{project_tag_key_id}/values
```

Results are sorted by the lower-case form of each value. One call covers one tag key, the one whose ID fills the `{project_tag_key_id}` placeholder. This operation is named List Project Tag Values, and it is part of the beta Admin API for project tags.